**How do I attach a skill I built myself when creating an agent? I've only seen examples like `"xlsx"`.**

`"xlsx"` identifies an Anthropic-managed skill, which uses `type: "anthropic"`. Your own skill takes the other entry shape in the `skills` array of the Claude API's Create Agent endpoint (`POST /v1/agents`). Set `type` to `"custom"` and put the skill's tagged ID in `skill_id`. That ID looks like `skill_01XJ5...` and must be 1 to 64 characters long. A `version` field is optional and takes a string or null. The endpoint is in beta, so the request has to carry `managed-agents-2026-04-01` in the `anthropic-beta` header.

```json
{
  "skills": [
    {"type": "custom", "skill_id": "skill_01XJ5..."}
  ]
}
```

Replace the shortened ID with your skill's full one.